# Timeline: one support thread across a compaction

This walkthrough follows an Acme support agent on `claude-opus-5-6` that uses a message thread (an append-only conversation stored by the Claude API) with threshold compaction. Both are beta features.

**Create request.** The client sends the headers `message-threads-2026-08-12` and `compact-2026-01-12` with the `compact_20260112` edit, `pause_after_compaction` set to `true`. These are fixed fields, so every later request repeats them unchanged, along with any `trigger`.

**Below the trigger.** The thread runs as usual.

**The request that reaches the trigger.** It delivers a `tool_result` from an order lookup. The API writes the summary and stops with `stop_reason` `"compaction"`. The response holds a `compaction` block, perhaps beside others such as server tool blocks. Neither the response nor this request's messages are stored, so continuing from its `id` would return a 404 error.

**Check.** A `content` of `null` means no summary exists, and the client must not start a thread from it. Here it holds text, which already covers the `tool_result`, so that message isn't resent.

**New create request.** Headers, edit, `system` and the agent's `tools` (omitted below) are sent again. The first message is an `assistant` message holding the block alone:

```json
{
  "model": "claude-opus-5-6",
  "max_tokens": 16000,
  "system": "You are a support agent for Acme. Keep replies short.",
  "thread": { "type": "create" },
  "context_management": {
    "edits": [{ "type": "compact_20260112", "pause_after_compaction": true }]
  },
  "messages": [
    {
      "role": "assistant",
      "content": [{ "type": "compaction", "content": "[summary text]" }]
    }
  ]
}
```

**Afterward.** The client continues from the new thread's first response `id`. Should a 404 error occur later, replay begins at that `assistant` message.